A solutions architect has a client on the call and wants the agent to begin building right now, not several minutes from now.

Work in Anthropic's archived riv2025-long-horizon-coding-agent-demo starts from a GitHub issue carrying a rocket reaction. A poller picks such issues up on a 5-minute cycle, and running the "Agent Builder" workflow by hand skips that wait. With the demo's own repository, and `ISSUE_NUM` replaced by the new issue's number, the commands are:

```bash
gh issue create --repo KBB99/riv2025-long-horizon-coding-agent-demo \
  --title "[MVP] Canopy Build" \
  --body "Build the Canopy app as specified in BUILD_PLAN.md."
gh api repos/KBB99/riv2025-long-horizon-coding-agent-demo/issues/ISSUE_NUM/reactions -f content=rocket
gh workflow run "Agent Builder" --repo KBB99/riv2025-long-horizon-coding-agent-demo -f issue_number=ISSUE_NUM
```

Canopy is the demo app. The third command is the immediate trigger.